Debugging a sailing-forecast assistant, a developer prints the environment variable meant to hold the weather provider's key. The output is a stand-in value, not the key, and it looks like a bug.

It is the intended behavior for an environment variable credential in a Claude Managed Agents (beta) vault. The secret stays outside the sandbox, and code running there sees only a placeholder.

Three things limit such a credential: the hosts the credential allows, its injection location, and the environment's allowed hosts. If forecast requests fail, the developer should check all three, confirming that the weather host is allowed both by the credential and by the environment. The agent can still use the credential on an allowed host, so the key's permissions should be limited at the weather provider.